Disclosable financial interests, in the clinical-trial-protocol skill from Anthropic's life-sciences repository, come in four kinds for clinical investigators. The first is compensation where any payment is tied to study outcome. The second is a proprietary interest in the product, such as a patent, trademark, copyright or licensing. The third is equity interest in the sponsor exceeding $50,000. The fourth is significant payments of other sorts exceeding $25,000 annually for services not directly related to the study.